`DELETE /v1/compliance/apps/projects/documents/{document_id}` is the Claude Compliance API call that deletes a text project document (`claude_proj_doc_...`). If the ID doesn't exist or the document is already gone, it responds with 404 `not_found_error` and this message:

```text
No project document found with the provided id, or it has already been deleted.
```

The document content and metadata endpoints report the same condition without the final clause:

```text
No project document found with the provided id.
```